Accidentally wiping out an organization's dated cost basis overrides is a risk when editing strategy periods in TRES Finance, since an update swaps out the entire set of periods. The safeguard in the tres-cost-basis skill is a read before the write. Claude first retrieves the periods already in place with `getCostBasisStrategyByDate`, and only then sends the period-based update. The mutation with this replace-everything behavior is `updateCostBasisStrategyByDate`:

```graphql
updateCostBasisStrategyByDate(
  defaultStrategy: $defaultStrategy,
  strategyPeriods: $strategyPeriods
) { success message }
```